**Briefing: multi-tab persistence in the Zoom plugin's Cobrowse guidance**

The Zoom plugin is a partner-built Claude plugin kept in Anthropic's GitHub repository `anthropics/knowledge-work-plugins`, under `partner-built/zoom-plugin`. Its README describes it as a plugin for planning, building, and debugging Zoom integrations. It is meant to help a developer choose the right Zoom surface, shape an implementation, debug failures, and reach the right Zoom references without reading the whole documentation tree first.

The plugin organizes its material as skills in a `skills/` directory, and one of them, `cobrowse-sdk`, concerns Zoom Cobrowse. Its examples include a short page titled "Multi-Tab Persistence", stored at `skills/cobrowse-sdk/examples/multi-tab-persistence.md`. Multi-tab persistence here means a Cobrowse session continuing across browser tabs.

The page makes a single claim: "Cobrowse sessions can continue across tabs when configured correctly and browser constraints are met." That claim carries two conditions. The session has to be configured correctly, and the constraints of the browser have to be satisfied. Continuity across tabs is therefore presented as something Cobrowse can do when both conditions hold, and it is not promised as a default or unconditional behavior.

The example does not list the configuration settings or the browser constraints, and it contains no code. For further reading it points to two references, labeled "Features (official)" and "Get Started".